`/v1/agents/{agent_id}` and `/v1/sessions/{session_id}` each serve both a read and an update in the Claude Managed Agents API (beta). `GET` fetches the resource's details, and `POST` on the identical path updates it:

```
GET  /v1/agents/{agent_id}        GetAgent
POST /v1/agents/{agent_id}        UpdateAgent
GET  /v1/sessions/{session_id}    GetSession
POST /v1/sessions/{session_id}    UpdateSession
```

The Python and TypeScript SDKs expose each pair as `retrieve` and `update` under `client.beta.agents` and `client.beta.sessions`. The Go SDK calls them `Get` and `Update`.